Two near-identical tool definitions have appeared in a tea subscription shop's Go repository. One is meant for executed code to call, and the other carries a sample order number. The developer split them because she thought each setting needed its own tool.

One `anthropic.ToolParam` holds both. In the Go SDK for the Claude API, `AllowedCallers` enables programmatic tool calling (calls from the code execution tool) and `InputExamples` supplies example inputs. They are plain fields with no beta namespace or header.

```go
{OfTool: &anthropic.ToolParam{
    Name:        "lookup_order",
    Description: anthropic.String("Look up an order by id. Returns it as JSON."),
    InputSchema: anthropic.ToolInputSchemaParam{
        Properties: map[string]any{"order_id": map[string]any{"type": "string"}},
        Required:   []string{"order_id"},
    },
    AllowedCallers: []string{"code_execution_20260120"},
    InputExamples:  []map[string]any{{"order_id": "A-1001"}},
}},
```

Because `AllowedCallers` is set, the same `Tools` list must also include `{OfCodeExecutionTool20260120: &anthropic.CodeExecutionTool20260120Param{}}`.